**A tab showing a `data:` or `file:` URL**

The contents of a `data:` URL reach Claude when your driver lists it as a tab's URL. So does the path of a `file:` URL, and so do a username and password written into an address. Download URLs and the URL returned by `navigate` travel the same way. Apart from trimming the ends, swapping control characters such as line breaks for spaces and truncating at 4,096 characters, nothing is altered, because the beta browser toolset in the Python and TypeScript SDKs does no URL parsing.